The developer of a sheet-music transcription app keeps a wiki table of every platform feature the app touches, with one column per data-handling status. She reaches the Console screen where her team replays agent runs and wonders whether it needs a different HIPAA entry from the API calls behind it.

It takes the same entry. That screen is the session viewer, part of Claude Managed Agents (beta), and Managed Agents is not eligible for HIPAA. The status applies to all Managed Agents sub-features, so the viewer has no separate standing. The applicable endpoints are:

* `/v1/agents`
* `/v1/sessions`
* `/v1/environments`

She writes "Not eligible" in the HIPAA column for the viewer and for each of the three endpoints. The neighboring zero data retention (ZDR) column also reads "Not eligible", with one exception: self-hosted Managed Agents under Legacy ZDR.